**What does `PATCH /rooms/events` do in the Zoom Rooms API? There's no room ID in it.**

It updates E911 digital signage, and its operation ID is `manageE911signage`. The Rooms reference in the Zoom plugin for Claude summarizes it as "Update E911 digital signage". Take care not to confuse it with `PATCH /rooms/{id}/events` (`ZoomRoomsControls`), which includes a room ID and is the call for using Zoom Room controls.

A related read operation sits under the same Zoom Rooms tag: `GET /rooms/digital_signage` lists digital signage contents, with operation ID `listDigitalSignageContent`.

```
PATCH /rooms/events            # manageE911signage
GET   /rooms/digital_signage   # listDigitalSignageContent
```

Both paths are relative to `https://api.zoom.us/v2`.